**Q: Upgrading from Claude Sonnet 4 to Claude Sonnet 5.6. What will I see if a response runs out of context window?**

Claude Sonnet 5.6 stops generating, and the Messages API response has the stop reason `model_context_window_exceeded`. A stop reason is the value that tells your code why a response ended, and this one means the response filled the context window.

When you migrate from Claude Sonnet 4, add `model_context_window_exceeded` to whatever code checks stop reasons, such as a switch statement or a list of expected values. The same step applies to code coming from earlier Sonnet models like Claude Sonnet 3.7, which follow the Claude Sonnet 4 migration steps.